**Productivity gains of 25–50% across teams**

A productivity increase of between 25% and 50% across teams is one of the two headline numbers in an Anthropic customer case study on Claude Enterprise. The gains were seen during an initial pilot program, when Claude was added to key workflows inside a North American software company. That company was GitLab, and the product under pilot was Claude for Work.